Split domains, which let one verified domain sign in to Claude through several identity providers, suit a company with one domain and two regions. At Northwind Traders, a fictional parent organization, everyone uses northwind.com, but staff in the US sign in through Okta and staff in Europe through Microsoft Entra. When each identity provider is set to "Only people in its SCIM directory", users see only their own. The feature is in beta for parent organizations enrolled in centralized management, on Enterprise plans and Claude Platform.